`https://aws-external-anthropic.$AWS_REGION.api.aws/v1/organizations/external_keys` is the URL of the beta Create External Key endpoint on Claude Platform on AWS. A POST to it creates an external key config, a record of a KMS provider's identity and auth coordinates that belongs to the caller's organization. The `$AWS_REGION` variable sits inside the hostname, between `aws-external-anthropic` and `api.aws`, so the AWS region is part of the address. The path after the host matches the one used with `api.anthropic.com`.

```
POST https://aws-external-anthropic.$AWS_REGION.api.aws/v1/organizations/external_keys
```